Two Secret names in the sample delete command may not cover a removed Helm install of a Claude Enterprise MCP tunnel. List first, then name every Secret you find.

```bash
kubectl -n mcp-tunnel get secrets
kubectl -n mcp-tunnel delete secret mcp-tunnel tunnel-connect
```

Replacing a connect token or your own certificate authority (CA) changes a name. The setup token is in `tunnel-setup`, your own server certificate in `tunnel-tls`, your own CA in `tunnel-ca` and the connect token in `tunnel-connect`. The CA and server certificate that setup stored are in `mcp-tunnel`.